Hana leads a backend team whose service began costing more partway through the month. She suspects that a code change is responsible, and she would normally read through the merged pull requests around that week to find a candidate.

The GitHub connector in Claude Cowork covers this step. Connectors give Claude direct access to a tool, with permissions and access controlled by the user. In the cloud cost anomaly workflow, where Claude explains jumps in a cloud bill and names an owner for each, the GitHub connector lets Claude check what merged into the owning service around the date the spend changed.

This connector is optional. The workflow's other two connectors are Snowflake, for cost-and-usage tables, and Datadog, for traffic, deploys, and jobs. Hana adds GitHub alongside them because she wants code changes examined as possible causes.